**Q: I passed claude.ai user IDs to `claude_tag_user_ids[]` and got nothing. How do I narrow per-user cost to Claude in Slack?**

That filter expects Slack user IDs such as `U0123ABCDEF`, not claude.ai user IDs. On the legacy Claude Enterprise endpoint `GET /v1/organizations/analytics/user_cost_report` (`read:analytics` key), two filters target Claude Tag, which is Claude in Slack. `claude_tag_user_ids[]` never matches usage outside Claude Tag, or Claude Tag usage not attributed to a single user. `claude_tag_categories[]` selects spend categories: `dm`, `engaged`, `monitoring`, `proactive` or `scheduled`; usage with no category never matches.

```
GET /v1/organizations/analytics/user_cost_report?starting_at=2026-03-01T00:00:00Z&claude_tag_user_ids[]=U0123ABCDEF&claude_tag_categories[]=dm
```

The report still includes only cost attributed to a user account, so direct messages appear only for members who connected a Claude account.